# Sorting async tools errors by stage, then by code, then by message

An application built on Claude Managed Agents (beta, header `managed-agents-2026-04-01`) can classify the errors of a session with async tools in three passes.

**First pass: the stage.** Errors arise when the session is created, when the API rejects a `user.message` event, and while the session runs. Errors from the last stage appear as events on the session's stream, so code that inspects only response statuses doesn't see them.

The stage matters because status 400 is shared. A 400 on a `user.message` event can mean that the session reached its budget, which raising or removing the budget fixes. Budget amounts are in cents, so "500" is $5. A 400 at creation points to a different set of causes.

**Second pass: the error code.** Creation has three async tools errors, all with status 400:

| Situation | Error code |
| --- | --- |
| The model is unsupported | `async_tools_unsupported` |
| Async tools aren't available for the session | `async_tools_unsupported` |
| `async_tools` is `null` | Not one of the two errors with that code |

**Third pass: the message.** The first two rows share a code, so the text separates them. A message containing `does not support async tools` names the model at fault, and a supported model resolves it. A message containing `is not available for this session` means that Anthropic doesn't offer async tools to the caller or for the session's configuration, or has stopped offering them. Contacting support is the route there.

Dropping the field resolves both. Its name is `async_tools`, spelled `asyncTools` in the Java and PHP SDKs and `AsyncTools` in the C# and Go SDKs.